**Users of our site builder want a say in the look before any code gets written. Is there a pattern for this on Claude Opus 4.8?**

Have the model pitch design options first and build only after the user chooses:

```text
Before building, propose 4 distinct visual directions tailored to this brief (each as: bg hex / accent hex / typeface — one-line rationale). Ask the user to pick one, then implement only that direction.
```

This gives your users control, and it breaks the persistent cream-and-serif default style of Claude Opus 4.8. The directions also differ meaningfully from run to run. For that reason, it is the approach to adopt if your builder previously depended on `temperature` for design variety.